**Memo: supply chain exposure in agent deployments**

To: Engineering and vendor risk teams
Re: Points from Anthropic's guide "Zero Trust for AI Agents"

Agent supply chains differ from static software supply chains. According to the guide, agentic ecosystems often compose capabilities at runtime, loading external tools and agent personas dynamically, and this expands the attack surface beyond what traditional software composition analysis can handle. The guide also warns that frontier models are very effective at recognizing the signatures of known, already-patched vulnerabilities in unpatched upstream components.

Models are part of the chain. Poisoned weights and compromised fine-tuning data can introduce backdoors that persist through deployment. The guide cites Anthropic research in which just 250 injected malicious documents were enough to backdoor LLMs from 600 million to 13 billion parameters, and it states that these backdoors persist through safety training, including supervised fine-tuning and RLHF.

For the vendor risk team, the guide recommends two questions in the third-party risk management process. Suppliers should be asked how they are preparing for accelerated exploit timelines, and whether they are scanning their own code.

For engineering, the guide draws attention to redundant libraries. Most large codebases collect multiple libraries doing the same job, for instance several HTTP clients or several JSON parsers, and each adds attack surface with no functional gain. The suggested exercise is a one-hour dependency-tree audit, in which a frontier model is pointed at the lockfile and asked which dependencies overlap and what migration would look like. The guide says such an audit often surfaces consolidation worth doing.